Back at his desk after the Code with Claude conference, a machine learning engineer wants his team's evaluation suite checked for flaws, with findings specific enough to turn into tickets.

The audit phase of the `eval-audit-and-sweep` skill, from Anthropic's "Picking the Right Model" workshop, is meant to be run this way. He installs the skill, opens Claude Code in the eval repo and pastes the prompt from the workshop README:

> Use the eval-audit-and-sweep skill to audit this eval suite. Walk through task design, harness design, metrics hygiene, and grader design, cite specific files and task IDs, and offer to fix anything small you find.

The prompt names the four areas of the skill's checklist, asks for citations to particular files and task IDs, which suits his tickets, and asks Claude to offer fixes for small problems it finds.